While copying a configuration from a test setup, a developer on a ski resort's lift-status assistant kept the old domain value. Now tool calls fail, and the proxy in the MCP tunnel stack (MCP tunnels are a Claude Platform research preview) prints `no route for host`.

Two causes produce that message. Either `tunnel_domain` differs from the domain assigned to the tunnel, or someone changed `config.yaml` and never restarted the proxy. The resort's case is the first, but one procedure covers both.

The developer opens the tunnel detail page, copies the domain displayed there exactly, and sets `tunnel_domain` to it. Then the proxy gets a restart:

```bash
docker compose restart mcp-proxy
```

Skipping the restart would leave the second cause in place, since an edited `config.yaml` without a restart triggers the same log line.